Two assumptions can mislead a security reviewer who checks Claude Managed Agents (beta) on Claude Models on Google Cloud (Anthropic managed). One is that access granted for a workspace stays inside that workspace. The other is that withdrawing access shuts down whatever is in progress. Neither holds. A granted role covers all the workspaces that the Google Cloud project contains, and both running sessions and scheduled deployments continue after Google Cloud access is revoked. These two pitfalls belong to Google Cloud IAM, which controls access on this platform.